The `supplier-selection` skill in Anthropic's StockPilot workshop normally picks the supplier with the highest weighted score, but it defines an expedite override. When the `reorder-policy` skill has flagged the order as expedite, Claude is told to ignore the score. It instead picks the supplier with the lowest `lead_time_days` among those whose `min_order_qty` is less than or equal to the target order quantity.